**Q: I want one handler for all my Zoom Web SDK breakout-room failures, but then how does it know what went wrong and what to tell the user?**

Use two fields on the error object. The pattern in the breakout-rooms reference of the Zoom plugin for Claude (anthropics/knowledge-work-plugins) switches on `error.method`, which names the call that failed. Inside each case it tests `error.errorMessage` with `includes()`, looking for a substring that decides which message to show. Here is the example handler trimmed to one case:

```javascript
function handleBreakoutError(error) {
  switch (error.method) {
    case 'createBreakoutRoom':
      if (error.errorMessage.includes('not support')) {
        alert('Breakout rooms not enabled for this meeting');
      }
      break;
  }
}
```

The full example adds a second case, for `assignUserToBreakoutRoom`, built the same way.